The finance lead at a logistics startup is comfortable with the first-year quote for a route-planning subscription but cannot tell what the bill will look like in year three. Anthropic's claude-for-legal repository addresses this in the price escalation check of the saas-msa-review skill, in the commercial-legal plugin.

The check looks at three things. The annual escalator may be a fixed percentage, tied to CPI, or uncapped. Usage overage pricing may follow a published rate card, a premium rate, or be unspecified. The scope of "fees" may cover the subscription only or extend to broadly defined "additional services". The skill tells Claude to list what the contract says on each and compare it with the team's position in `~/.claude/plugins/config/claude-for-legal/commercial-legal/CLAUDE.md`. It pays attention to these terms because, in subscription deals, the dollars compound over renewals.